**Is prompt injection only a concern for tools that fetch web pages?**

*My Claude Messages API agent never browses. It reads support tickets and build logs through custom tools, so I figured injection didn't apply.*

It applies, because prompt injection can happen with any Claude tool. Tool output can carry text from sources outside your control, and a ticket, an email or a build log counts just as a fetched page does. An attacker who can influence that text might embed instructions that try to redirect Claude, which is called indirect prompt injection. The exposure exists with ordinary tools too. Async tools, where you answer a call with `status: "running"` and send the outcome later, add to it by raising the chance that fake text passes for a tool's result.